**Forks in the road and open-ended review: how the QuickDesign skill shapes its confirmation gates**

The QuickDesign skill, part of the quickdesign plugin in the anthropics/claude-plugins-community repository, has Claude pause for the user at confirmation gates during paid image and video generation. Its reference file `confirmation-rules.md` sorts those pauses into two shapes. The `AskUserQuestion` tool, which shows a clickable picker of 2-4 options, is for "forks in the road", meaning choices between alternatives such as a model, a style or an aspect ratio. A plain prose pause is for "open-ended review". The skill counts both as confirmation gates that differ only in shape.

Two situations show what belongs on the prose side. The first is open-ended approval, where the user might want to type custom feedback. A banana edit is an image edit (made with nano-banana-2 in the skill's example plan) that then serves as a reference for Seedance video generation. When Claude asks "does this banana look right?", the rules call for a normal prose pause. The picker does add a free-form `Other` field automatically, and the skill says that field is fine, but it holds that the content of such feedback is more nuanced than 4 buttons can carry.

The second situation is Gate 1, the plan summary that Claude emits before any paid generation. It covers items such as type, model, references, style, script and estimated cost. The skill makes this summary a long structured prose dump on purpose and tells Claude not to deliver it through `AskUserQuestion`, because the user needs every parameter in view at once and a 4-option subset would show only part of the plan.